A permission mode in Claude Code sets which actions Claude can take during a session without asking the user first. Auto mode is the built-in starting permission mode for interactive terminal sessions and VS Code sessions. That built-in choice is not fixed, because settings can change which mode a session starts in. Users and their organizations configure these permissions directly.